**Is there a "run it anyway" option after the server flags a call as high-risk? I'd like to add that button for admins.**

Your client has no way to reverse that decision. Under the `auto` permission policy in Claude Managed Agents (beta), a call the server evaluates as high-risk is denied, and the denial stands. Approval with `user.tool_confirmation` is for calls whose `evaluated_permission` is `"ask"`.

The session itself carries on. The agent receives an error tool result in which `is_error` is `true` and the content reads `Permission to use {tool_name} has been denied.` If you want an admin to decide on each call to a given tool, set that tool's policy to `always_ask`, which makes every call wait for your approval.